Insufficient resolution is a failure mode in which an eval cannot see the effect a decision depends on, even though its cases, harness (the scaffolding that runs them), metrics and grader are all correct. For an eval of a Claude API application, test for it at two points: ahead of the first full pass, and again ahead of round 1 of a hillclimb, the iterative process of improving a prompt or configuration against the eval. Finding the problem only after several paid rounds is the expensive way.